OpenTelemetry tracing on the Claude API has the status Available for the Messages API and also for Managed Agents. In both cases it covers all models. OpenTelemetry is a vendor-neutral standard in which a trace records one request through a system and a span records one step, such as a model request or a tool use. An application on the Claude API can therefore trace single Messages API requests as well as Managed Agents sessions.